**How a request to Claude Models on Google Cloud (Anthropic managed) is authenticated**

Claude Models on Google Cloud (Anthropic managed) is the Claude API, run by Anthropic and reached through a Google Cloud project. Because Google Cloud handles access, the credential on each request is a Google one: an OAuth 2.0 access token with the scope `https://www.googleapis.com/auth/cloud-platform`, placed in an `Authorization: Bearer` header.

The request first arrives at Google Cloud's gateway, `claude.googleapis.com`, which works through three steps. It begins by checking the caller's Google Cloud credentials. Next it checks whether the caller holds the IAM permission that this particular request needs, and if not, Google Cloud answers with an HTTP 403 error. Finally, it forwards the request to Anthropic, and Anthropic validates it.

API keys play no part in this design. The offering doesn't use them, and the Claude Console won't let you create one for the Anthropic organization that setup creates. Accordingly, the SDK client for this offering ignores three environment variables: `ANTHROPIC_API_KEY`, `ANTHROPIC_AUTH_TOKEN`, and `ANTHROPIC_BASE_URL`.

The SDK client obtains its token through Application Default Credentials (ADC), and every credential source that ADC supports is usable. A developer on a local machine runs `gcloud auth application-default login`. Code running on Google Cloud, for example on Compute Engine, GKE, or Cloud Run, needs no such step, since the client automatically uses the service account attached to the workload.